The policy check in the ticket-deflector skill's refund-denial example, from Anthropic's Small Business plugin, is labelled "the step that decides this reply." Before drafting anything, Claude reads both the written refund policy and the relevant help-centre article. In the made-up scenario, the policy accepts returns within 60 days and the purchase is fourteen months old, so no refund is available. The article "Appliance warranty claims" shows a remedy that costs the customer nothing: a two-year manufacturer warranty claim that the business files for her.